A product manager named Tomás wants to know whether his team's new Claude prompt on Amazon Bedrock is any good. One engineer proposes a script, another wants an AI to judge the answers, and the support lead offers to read them herself.

All three proposals are recognized ways to grade model output in a prompt evaluation, where a grader is whatever turns an output into a measurable quality signal. Claude Academy's Claude with Amazon Bedrock course names them:

- **Code graders** evaluate outputs programmatically using custom logic.
- **Model graders** use another AI model to assess quality.
- **Human graders** are people who manually review and score outputs.

Tomás also has an old and a new version that he wants judged against each other. Model graders and human graders can compare two versions, so the AI judge or the support lead can take on that question.